**What `track_progress` preserves in Claude Code Action v1.0**

`track_progress`, the Claude Code Action v1.0 input that turns on tracking comments, also preserves GitHub context. It automatically includes all PR or issue details, comments and attachments. Custom prompts work with it too: the workflow's `prompt` is injected as custom instructions while the context is maintained. Both inputs can therefore appear in one step:

```yaml
with:
  track_progress: true
  prompt: |
    REPO: ${{ github.repository }}
    PR NUMBER: ${{ github.event.pull_request.number }}

    Review this PR for security issues
```